A dream may be missing from the default list in the Claude API's Dreams API and yet come back normally when fetched by its `drm_...` ID. That combination, hidden from the list but retrievable by ID, describes a dream that has been archived. Dreams are asynchronous jobs that reorganize a memory store, and the API for them is in research preview. The irreversible call that puts a dream in this state is Archive a Dream, `POST /v1/dreams/{dream_id}/archive`.